A finance analyst is forecasting spend for a Claude-powered meeting-notes tool. His spreadsheet holds one token count per document, estimated from its length, and he multiplies that count by each model's rate.

The single count is the flaw. Tokens are the pieces of text that Claude bills by, and a model's tokenizer is the part that splits text into them. Not every Claude model uses the same tokenizer, so the same text can come to a different number of tokens on different models. Claude Haiku 4.5, for instance, uses a different one from Claude Sonnet 5 and Claude Opus 5.

The fix is to run the documents on each candidate model and read the counts from the `usage` block that every Messages API response includes. He records `input_tokens` and `output_tokens` separately for each model rather than estimating them from the text.